A tool, in Claude Code, is a capability that Claude can invoke while it works. Examples include reading a file, editing, running bash and searching the web. Each tool call appears in the transcript of the conversation, so you can see exactly what happened when Claude acted.